**`output_config.format` and `stop_reason` in a grading call**

`output_config.format` accepts a JSON schema on a Claude API request and turns on structured outputs. In an eval, it is the preferred way to get a score and explanation back from the judge, the Claude call that grades an app's output. The schema makes parsing deterministic on one condition: the response's `stop_reason` is `end_turn`. The alternative, a prompt line saying "respond with only JSON," is weaker, because free-text JSON fails on unescaped quotes in the explanation often enough to matter.